# Tool functions in applications built on the Claude API

An application built with Claude often has to answer questions that depend on the present moment, or has to do something on a user's behalf. Tool functions cover both needs: they give Claude access to real-time information and the ability to perform actions.

A tool function is a plain Python function written by the application's developer. It gets executed when Claude decides that it needs extra information in order to help the user. The question "What time is it?" shows the idea in its smallest form. If the application offers a date/time tool, Claude would call that tool to get the current time and could then answer.

The Claude Academy course "Building with the Claude API" implements three tools of this kind:

1. A tool that gets the current date and time.
2. A tool that adds a duration to a date.
3. A tool that sets reminders.

The first of these supplies real-time information, and the last performs an action, so the set illustrates both reasons for writing tool functions.

A finished Python function is not yet a tool that Claude can use. Two more pieces of work follow it. The developer writes a JSON schema, which is the description of the function that Claude is given, and then integrates the tool into the chat system. The order of work is therefore the function first, the schema second and the integration third. Building capabilities this way extends what Claude can do while keeping the application's code organized and maintainable.